While reviewing a draft protocol, a biostatistician asks when the number of participants gets worked out and which parts of the document feed it. He wants to proofread those parts first.

Step 4 of the clinical-trial-protocol skill, published in Anthropic's life-sciences repository, gives Claude this instruction: "BEFORE generating Section 9, perform sample size calculation." Two earlier parts of the protocol supply the inputs. Claude takes the primary endpoint description from Section 3 (Objectives and Endpoints), read from `waypoints/02_protocol_draft.md`, and classifies the endpoint's type. It takes the study design from Section 4 (Study Design).

Sections 3 and 4 are the ones for him to check. The endpoint type drawn from Section 3 decides which set of statistical questions the skill has Claude put to the user.